The `jq` path `.stop_reason` reads the stop reason from a non-streaming Claude Messages API response. It has a single segment because `stop_reason` is a top-level field of the JSON, not nested inside `content` or `usage`. This is the value to check in tool-use loops driven by cURL. With the reply captured in the shell variable `response`:

```bash
stop_reason=$(echo "$response" | jq -r '.stop_reason')
```